Two payee names that look alike might belong to separate people, or to the same person operating as both a sole proprietor and an LLC. For that reason a human, not an automatic merge, settles the question. The sample flag reads "These look like they may be the same person — confirm before filing:" and then lists each payee's amount and what the combined sum would be. This deduplication rule is given to Claude by tax-season-organizer, a skill in Anthropic's small-business plugin.